A genealogy service has two teams upgrading to Claude Sonnet 5.6. One writes book-length family histories in bulk on Claude Sonnet 5. The other matches census records on Claude Haiku 4.5. Both agents ask an advisor for help with hard cases, and the lead wants to know which items to put on whose ticket.

Limiting batch requests to 128,000 output tokens is a step for four starting models: Claude Sonnet 5.5, Claude Sonnet 5, Claude Sonnet 4.6 and Claude Haiku 5.5. The family-history team gets that item, and it isn't listed for Claude Haiku 4.5.

The advisor step reaches one model further. Replacing any advisor that Claude Sonnet 5.6 rejects, and expecting encrypted advice, covers those same four models plus Claude Haiku 4.5. Both teams therefore check their advisor and any code that reads the advice.